A physician advisor is handed an authorization request for an unusual device, and the automated search for an applicable coverage rule comes back empty. He asks whether the review ends at that point.

The prior-auth skill in Anthropic's anthropics/healthcare repository leaves that choice to the reviewer. Its Intake & Assessment subskill searches Medicare coverage policies through the CMS Coverage MCP Connector, and when no policy is found it tells Claude to display this warning: "No coverage policy found for this service. This may indicate service not typically covered."

Claude is then to offer two options: continue with a general medical necessity review, or abort the review. The warning says the gap may indicate that the service is not typically covered, which stops short of a coverage finding. Any recommendation that follows is a draft requiring human review.